The numbers 16000 and 64000 both appear in the cURL samples that Anthropic gives for calling `claude-opus-5-6` through the Claude Messages API. The smaller one belongs to plain requests that return a single JSON body. The larger one goes with the request that streams its reply as Server-Sent Events. Each is a value of the same body field, `max_tokens`, so a developer copying these samples writes the first line below for a normal call and the second for a streamed call.

```
"max_tokens": 16000
"max_tokens": 64000
```